**I'm new to Claude Tag in Slack. How does anything end up in its memory? Do I have to feed it everything myself?**

Telling it is one of three routes. Claude Tag memory, which is kept per channel, accumulates like this:

1. **You tell Claude.** Say "remember for this channel: reports go out as tables" and it saves the instruction.
2. **Claude saves facts on its own.** While working, it keeps notes such as decisions the channel made.
3. **Claude reads past sessions.** Ask it to look back and it lists earlier sessions in the channel and reads their transcripts. It can't full-text search across them, so name a timeframe or topic.

Claude decides what to save on its own and may skip a passing remark, so use the first route for anything that must stick.